**Pre-launch checklist: shipping per-message effort with the Python SDK**

Run through these checks before releasing code that changes Claude's effort level partway through a conversation.

**1. The team knows that the feature is beta.** Per-message effort has beta status on the Claude API and on every other platform that lists it. It needs a beta header, which is how developers reach experimental features and new model capabilities that have not yet become part of the standard API.

**2. The request carries the beta value.** In Python, call `client.beta.messages.create` and pass the value in `betas`:

```python
client = anthropic.Anthropic()

response = client.beta.messages.create(
    model="claude-sonnet-5-6",
    max_tokens=4096,
    output_config={"effort": "high"},
    messages=[
        {"role": "user", "content": "Outline a three-step test plan for a login form."},
        {"role": "assistant", "content": "1. Valid logins. 2. Invalid logins. 3. Lockout."},
        {"role": "system", "content": [], "output_config": {"effort": "low"}},
        {"role": "user", "content": "Give the plan a short title."},
    ],
    betas=["mid-conversation-output-config-2026-07-01"],
)
```

**3. The model is supported where it runs.** Only select models qualify. The Claude API, Claude Models on Google Cloud (Anthropic managed), Claude Models on Google Cloud (Google managed) and Microsoft Foundry (hosted on Anthropic) share these ten: Claude Fable 5.2, Mythos 5.2, Fable 5.1, Mythos 5.1, Opus 5.6, Opus 5.5, Opus 5, Sonnet 5.6, Sonnet 5.5 and Haiku 5.5. Amazon Bedrock, Amazon Bedrock (`bedrock-runtime`), Claude Platform on AWS and Microsoft Foundry (hosted on Azure) each have a shorter list.

**4. The top-level effort value stays unchanged.** The example holds it at `high`, so the cached prefix still matches.